**skill-creator's key patterns for file length and references**

The skill-creator skill in anthropics/claude-plugins-official lists three key patterns for organizing a skill's files. First, keep SKILL.md, the skill's required instruction file, under 500 lines; when it approaches that limit, add another layer of hierarchy along with clear pointers about where the model using the skill should go next. Second, reference files clearly from SKILL.md, with guidance on when to read them. Third, include a table of contents in any large reference file, meaning one of more than 300 lines.